A leftover API credential can stop Claude Code from launching on a machine where administrator policy demands the Claude apps gateway sign-in. It might be a key stored by a previous Claude Console login, an `apiKeyHelper` setting, or one of the variables `ANTHROPIC_API_KEY` and `ANTHROPIC_AUTH_TOKEN`. In that case Claude Code may quit during startup rather than fail on later model requests, provided the machine's managed settings contain `forceLoginMethod` or `forceLoginOrgUUID`.